**Which of the eight built-in Claude Managed Agents tools are missing on Amazon Bedrock, and does it depend on the model?**

Two are missing: web fetch (`web_fetch`), which retrieves content from a URL, and web search (`web_search`), which searches the web for information. The limitation is tied to the platform, not to a particular model. Amazon Bedrock offers Claude Managed Agents in beta for all models, with those two tools unavailable.

The other six tools in the agent toolset, `bash`, `read`, `write`, `edit`, `glob` and `grep`, are not named in that limitation. When a Bedrock agent needs to search the web, it can use AWS's Web Search Tool through Amazon Bedrock AgentCore Gateway.